Advisor-side cache misses can occur even with `caching` enabled on the Claude API's beta advisor tool, if the transcript quoted to the advisor model shifts from turn to turn. The executor model still receives advice of the same quality, but the calls cost more. One cause is context editing: `clear_thinking` configured with a `keep` value that is not `"all"`. To hold the advisor's cache steady, use `keep: "all"`.